**`pause_turn` and late results**

`pause_turn` is a `stop_reason` in the Claude Messages API. When a response with an unfinished server tool or MCP connector call has it, send the response back with no `user` message after it. If you have a late result (an async tool result for an earlier call), send it after the next response that isn't paused. The API accepts one with the paused response, but Claude might treat it as text in the other tool's output, tell the user, and wait.